Smartling's MCP server, available as a plugin in the Claude marketplace, can look up four kinds of linguistic resources: glossaries, style guides, translation memory and linguistic packages. The plugin's listing gives the reason for these lookups as checking terminology and brand voice. Users make them from an AI assistant connected to Smartling, a cloud-based translation management platform.